While testing a language learning app that pulls short articles for reading practice, a developer tries an address beginning with `view-source:`. The browser opens it without complaint, though the developer expected the library to accept only ordinary web addresses.

The browser toolset in the Python and TypeScript SDKs (in beta) doesn't check a URL's scheme, the prefix before the colon. Refusing schemes is the job of the driver, the code that operates the browser. It must refuse every scheme that it isn't meant to open, such as `javascript:`, `view-source:`, `data:`, and `file:`. Most drivers need only `http` and `https`.

In Python, a URL parsed with `urlsplit` can be tested with `parts.scheme in ("http", "https")`. Anthropic's example URL policy makes that test and also allows `about:blank`. The check matters because `file:` lets Claude read files on the browser host and `javascript:` runs script in the current page.